**Best way to sort a Claude Code session's OTel events chronologically? Sorting by `event.sequence` scrambles resumed sessions.**

Sort by `event.timestamp` first, and use `event.sequence` only to order events that share a timestamp.

The scrambling comes from how the counter works. Claude Code counts `event.sequence` per process, starting at 0 whenever a process starts. If you resume a session without forking it, the session keeps its `session.id` but takes its `event.sequence` values from the process that resumed it. Within that one session, a later OpenTelemetry event can then carry a lower value than an earlier event, or repeat a value you've already seen.